**Unrecognized `evaluation.type` and `reason_code` values in Claude Managed Agents**

`evaluation.type` and `reason_code` are fields on the tool-use events of Claude Managed Agents (beta): `agent.tool_use`, `agent.mcp_tool_use`, and `agent.custom_tool_use`. The first names the permission policy that produced a call's outcome, such as `always_allow`, `always_ask`, or `auto`. The second accompanies an `ask` or `deny` outcome under `auto`, with values such as `indeterminate` and `high_risk`. Write your client so that it tolerates a value it does not recognize in either field.